# Questions and answers: PR Steward commands and access

PR Steward is an agent that works on GitHub pull requests in repositories where it's on. The `claude-pr-steward-watching` label shows that it's watching one.

**Where does a start or stop command go?**
Put it at the start of a top-level comment on an open pull request.

**Which commands exist?**
`@claude steward` starts PR Steward. `@claude steward stop` and `@claude unwatch` stop it, and `@claude stop` stops it when the command is the whole comment. The start and stop commands have other spellings too: `@claude babysit`, `@claude watch`, `@claude babysit stop`, and `@claude watch stop`.

**Who can use them?**
A person needs write access to the repository to start or stop PR Steward with a comment. Starting it by adding the `claude-pr-steward-watching` label also takes write access. Stopping it by removing the label follows a different rule: any person GitHub allows to remove labels can do it.

**How do I start it on a pull request that was opened with the disable marker?**
This marker, included in the description at opening, keeps PR Steward off from the start:

```html
<!-- claude-pr-steward-disable -->
```

Remove the marker first, then start PR Steward.

**Why are progress comments still missing after `@claude steward unmute`?**
Muting makes PR Steward skip most comments that only report progress while it keeps working. Check the **Mute Steward's progress comments** switch in your PR Steward settings, under **Settings > Code** on claude.ai. When that switch was on as PR Steward started on the pull request, the unmute comment leaves it muted.